**Thinking on demand, and no required opening block**

Some assistant turns from Claude Opus 4.6 begin with thinking and others go straight to the answer, because the model thinks when the request calls for it. The final assistant turn may also begin with any kind of block. This is how the Claude API behaves with adaptive thinking, chosen by setting `thinking.type` to `"adaptive"`. Extended thinking, the `"enabled"` mode with `budget_tokens` that is deprecated on Claude Opus 4.6, is stricter: thinking comes at the start of every assistant turn, and a thinking block must lead the final one.